**Annotated trace: the two requests behind a tool-sourced citation**

When a custom tool supplies `search_result` blocks (developer content that Claude can cite) through the Claude Messages API, the exchange takes two calls. This Python SDK trace uses `claude-opus-5` and assumes a tool definition `knowledge_base_tool` named `search_knowledge_base` with a `query` input.

```python
from anthropic.types import (
    MessageParam, TextBlockParam, SearchResultBlockParam, ToolResultBlockParam,
)

client = Anthropic()
messages: list[MessageParam] = [
    {"role": "user", "content": "When does the warehouse ship orders?"}
]

response = client.messages.create(
    model="claude-opus-5",
    max_tokens=1024,
    tools=[knowledge_base_tool],
    tool_choice={
        "type": "tool",
        "name": "search_knowledge_base",
        "disable_parallel_tool_use": True,
    },
    messages=messages,
)

tool_use = next((block for block in response.content if block.type == "tool_use"), None)
if tool_use is not None:
    results = [
        SearchResultBlockParam(
            type="search_result",
            source="https://docs.company.com/shipping",
            title="Shipping Schedule",
            content=[TextBlockParam(type="text", text="Orders ship on weekdays at 3 pm.")],
            citations={"enabled": True},
        )
    ]
    messages.append({"role": "assistant", "content": response.content})
    messages.append({
        "role": "user",
        "content": [
            ToolResultBlockParam(
                type="tool_result", tool_use_id=tool_use.id, content=results
            )
        ],
    })
    final_response = client.messages.create(
        model="claude-opus-5", max_tokens=1024, messages=messages
    )
```

**Imports.** All four typed helpers come from `anthropic.types`. `SearchResultBlockParam` wraps each result, and `TextBlockParam` wraps the text inside it.

**First request.** `tool_choice` names the search tool, which forces the call so that retrieval happens on every run.

**Between requests.** The code scans for the `tool_use` block because it is not always first in `response.content`. Claude's turn goes into the history as an assistant message. A user message follows, holding a `tool_result` whose `tool_use_id` matches the call and whose `content` is the list of search results.

**Second request.** With citations enabled, `claude-opus-5` attaches them to the text blocks that draw on the shipping content. The question never asked for citations, and no special prompting is needed. One caution applies: a prompt that demands only JSON might produce few citations or none.